**Automatically approve** and **Manually approve** are the names that Claude's two permission modes carry in Cowork, in the mobile apps, and in admin settings. **Automatically approve** is the same as **Auto**, where Claude keeps working without stopping to ask about each step and automated safety checks run before most actions. **Manually approve** is the same as **Manual**, where Claude asks before using new tools or opening new sites.